To locate a bad entry in the secrets file of the self-hosted Agent Proxy for Claude Code, sort the entries by id and count to the number the proxy reported. For example, entry 2 is the second id in sorted order. After correcting it, the proxy needs a restart. The number comes from a startup error in the form `secret config: entry <n> of <m> (ids sorted)`.